**A migration that stops halfway**

On the 28th of the month, Yusuf, a backend engineer whose company is on Claude Enterprise, has Claude Code working through a multi-step database migration when he reaches his spend limit. He worries that the afternoon's output is gone.

Nothing he has already produced is lost. The request that is in flight when the limit is reached completes, but further requests are blocked. That is why a multi-step task in Claude Code or Claude Cowork may pause before it finishes.

Yusuf has two ways back in. He can pick up the work as soon as an admin raises his limit, which he can ask for by clicking "Request more usage." Otherwise he waits for limits to reset at 00:00 UTC on the 1st of the month. With a release due sooner than that, he sends the request.